**Q: We issued a hold and drafted a reserve recommendation memo. I assume both are internal steps that belong in the matter log, not the fact timeline that the litigation-legal /chronology skill builds. Correct?**

Yes. The /chronology skill in the litigation-legal plugin of Anthropic's anthropics/claude-for-legal repository uses those two cases as examples for its in-house `--matter` mode. That mode keeps `history.md`, counsel's running log, apart from `chronology.md`, the advocacy-facing timeline of facts. The issuing of a hold goes in `history.md` as an internal action. It usually does not go in the chronology, because it is not a fact of the dispute. The drafting of a reserve recommendation memo goes in `history.md` only.